**Q: My agent runs shell commands that call an internal service with an API key. On self-hosted Claude Managed Agents, I assume the key has to sit in the sandbox's environment for that to work. Right?**

It doesn't have to. Self-hosted Claude Managed Agents offers environment variable credentials for this case. The sandbox, where the agent's commands run, holds only a placeholder for the secret. When a command sends a request to the service, the egress gateway puts the real value into the agent's request. The command can therefore call your service with a working credential even though the sandbox has only the placeholder. Choose this feature when the caller is one of the agent's own commands and you want the secret kept out of sandboxes.